For coaching through the build-it-yourself steps of The Research Desk, a participant opens the workshop's directory in Claude Code. Each change is then either made for them or guided, with an explanation as the work proceeds. Commands like `/workshop act 1` and `/workshop next` drive this help, and they belong to the `/workshop` skill that ships with this Claude Managed Agents workshop.